**A 400 error when creating or updating a Managed Agents session**

Session creation in Claude Managed Agents can return a 400 error when the environment uses `limited` networking and two lists disagree. An update to a session can hit the same error by introducing the disagreement. For example, this combination fails when the web tool is enabled:

```
allowed_domains: ["docs.example.com"]
allowed_hosts:   ["example.com"]
```

The tool's domain list names a host that the environment's list does not cover. Either drop `docs.example.com` from the tool's `allowed_domains`, or add it to the environment's `allowed_hosts`.